An Owner at a publishing company has written Claude Code rules for the web and backend teams. Several technical writers and new hires belong to neither, and he wants them to keep the rules that they have now.

They need the catch-all, the part of group configurations in Claude Code server-managed settings that covers members who match no group configuration. At **Organization settings > Claude Code > Managed settings** on claude.ai, he clicks **Set** on **Everyone else** and adds JSON. Pasting in the organization-wide configuration leaves these members with what they have today.

If he skips the step, their local sessions receive no server-managed settings in group-based mode. Endpoint-managed settings, meaning policies deployed to the device through MDM profiles, registry policies or managed settings files, would still apply. Group configurations require an Enterprise plan and aren't available yet with HIPAA enabled.